How long can a harbor authority's berth-scheduling backend take to answer? Its developer has a lookup that waits on an old mainframe, and a script written by Claude (`claude-opus-5-6`) is paused until the result comes back.

The limit is about 4 minutes. In programmatic tool calling, Claude's code runs in a code execution container (`code_execution_20260120` or later) and pauses while your application produces a `tool_result`. If that result doesn't arrive in time, the pending call raises a `TimeoutError` inside the running code. The documented message looks like this:

```text
TimeoutError: Calling tool ['query_database'] timed out (no response after 270s).
```

Claude receives the error in `stderr` and typically retries the call, so the backend may see the same lookup again. Putting a timeout on the mainframe call keeps replies inside the window.